**Q: Am I right that after a compaction, Claude Code won't restore a nested `AGENTS.md` among the recently read files?**

Yes. When Claude Code's agents-md mod attaches a subdirectory's `AGENTS.md`, that file is not registered in the agent loop's read-file state, so the engine does not bring it back among the recently read files after a compaction. The plugin instead attaches the file again at the next `Read` under that directory. The missing registration has a second effect: if the file changes mid-session, the change is not re-announced. This is one of the ways the mod still differs from `CLAUDE.md` handling, and it applies to the modes that load `AGENTS.md`, namely the default `claude-md-or-agents-md` and `claude-md-and-agents-md`.